Reactive environment management with a tool such as direnv depends on knowing when the current directory moves. Claude Code signals that move to hooks, the user-defined handlers it runs automatically, whenever the working directory changes; Claude running a `cd` command is one such case. The event that fires on the change is named `CwdChanged`.